**Writing your own JSON Schema for MCP App tools**

A developer who writes JSON Schema by hand for an MCP App's tools has three pieces to supply in the view's script, which runs the rendered UI in Claude. One piece lists the tool definitions. Another executes each call and checks its arguments, because no validation is done by the handlers. The last is `{ tools: { listChanged: true } }`, passed as the second argument to the `App` constructor. In the MCP Apps SDK, the listing piece is the `app.onlisttools` handler and the executing piece is `app.oncalltool`.